Before sending two technicians abroad for a week, an office manager at an engineering firm wants to know what phone data would cost in the destination country and how much data each option includes. He would like an AI agent to do the comparison and then help with the order.

The Saily MCP server covers these steps. Saily is an eSIM store with mobile data plans for travel across 190+ countries, listed as a plugin in the Claude marketplace, and its MCP server is the interface that AI agents use to work with the store. Saily's listing names three things that the server lets agents do: browse plans by country, compare prices and data allowances, and help users purchase eSIMs.

The manager can select "Add to Claude" on the Saily listing, name the country, and ask for plans compared by price and data allowance.